**Totals from spreadsheets, summaries from PDFs, labels from photos: one cost strategy or three?**

Treat them separately on the Claude API. For the spreadsheets, use the Files API together with code execution. Totals are something to compute, so the sandbox that runs the code earns its place and the context cost goes down.

The PDFs depend on the task. The same pairing helps when there is something to extract or compute, such as figures pulled from tables in a report. When the job involves neither, the sandbox only adds tokens, so skip it.

Photos have their own lever: downscale each image to the size that the task actually requires. Check the labels against your eval afterward to confirm that the smaller images still carry enough detail.